An entire account, project, or subscription can fall under zero data retention (ZDR) when Claude is served through a cloud provider. For a platform whose customers, called end customers, are approved for ZDR individually by Anthropic, that breadth raises the question of how approved requests should be sent, and the platform's account team is the party to ask. The three services concerned are Claude Models on Google Cloud (Google managed), Amazon Bedrock, and Microsoft Foundry.